**Is the version header mandatory when fetching an RBAC group? And what value should it have?**

For the Claude API's Get RBAC Group endpoint (`GET /v1/organizations/rbac_groups/{rbac_group_id}`), `anthropic-version` is listed as an optional string header, so it isn't marked as required. Anthropic's example request still includes it, with the value `2026-10-21`:

```bash
curl https://api.anthropic.com/v1/organizations/rbac_groups/$RBAC_GROUP_ID \
    -H 'anthropic-version: 2026-10-21' \
    -H "Authorization: Bearer $ANTHROPIC_API_KEY"
```

If you want your call to match the example, send `anthropic-version: 2026-10-21`. The endpoint retrieves one RBAC Group by ID and, like the rest of the RBAC Groups API, is limited to Claude Enterprise organizations.